An archivist digitizing old maps has written a Python function that crops and enlarges a region when Claude asks. The crop works, but he is unsure how to get the output back into the conversation, especially when one response holds several requests.

In a manual Messages API loop this takes three steps, as the Claude Cookbook's zoom tool notebook shows. First, append Claude's turn as an assistant message. Next, build one `tool_result` block per call, linked to the call through `tool_use_id`. Last, send all the blocks together in a single user message:

```python
messages.append({"role": "assistant", "content": response.content})
tool_results = []
for block in tool_calls:
    result = ...  # the handler's text and image blocks
    tool_results.append(
        {"type": "tool_result", "tool_use_id": block.id, "content": result}
    )
messages.append({"role": "user", "content": tool_results})
```

Here `tool_calls` is the list of `tool_use` blocks from the response. The loop then calls `client.messages.create` again.